An architecture firm has a spare Windows workstation and a Linux box, and wants one of them to run tools for a drawing-review agent that remembers each client's standards across projects.

The Linux box is the one to use. Memory stores on a self-hosted Claude Managed Agents worker need a POSIX host, meaning Linux or macOS only, and a case-sensitive filesystem is recommended. The SDK worker, `EnvironmentWorker` in Python, TypeScript or Go, downloads stores beneath `/mnt/memory`, so that parent directory has to be prepared before the worker starts:

```bash
sudo mkdir -p /mnt/memory && sudo chown "$USER" /mnt/memory
```

Create only the parent, because the worker makes each store's subdirectory itself. The `ant` CLI worker and the C#, Java, PHP, Ruby and Rust SDKs don't mount stores, and the feature isn't available on Claude Platform on AWS or Claude Models on Google Cloud (Anthropic managed).